`localhost:8080` is an example of an MCP server name that Claude Sonnet 5.6 refuses. Used with the Claude API's MCP connector, it returns a 400 error, and the colon is the reason. A short name composed of ASCII letters, digits, hyphens, and underscores can stay exactly as it is. Names outside that pattern aren't all rejected, but each one should be tested against Claude Sonnet 5.6, and the server renamed if the API turns the name down.